The launch checklist for a beekeeping-log app has five steps, and step two is "create a fresh Claude API organization under our usual account." The developer who wrote it expects the newcomer to behave like the company's first organization, where prompts and responses are not kept after each reply.

That behavior comes from zero data retention (ZDR), which prevents prompts and responses from being stored at rest once the response is returned, except where needed to comply with law or combat misuse. ZDR is enabled one organization at a time. Sharing an account with an organization that has it passes nothing along, so the new organization starts without it. The checklist needs one more step: ask the Anthropic account team to enable ZDR separately for the beekeeping app's organization. Any organization created later needs the same request.